**A 200 status can mean two things in a prefix check test**

You edited the system prompt of a Claude Opus 5.5 conversation, resent it with the beta header `thinking-binding-controls-2026-08-01` and no `prefix_mismatch_behavior`, and the Claude API returned 200. Look at `input_transformations` next. With no entries, no thinking block failed the prefix check on preceding content, and the run is uninformative: verify that a thinking block from that model is present. Entries of type `thinking_mismatch_allowed` mean that failing blocks reached Claude without an error. A rejection would have been a 400 error saying `bound to a different conversation`.